A weather dashboard's backend already downloads chart pictures for its own processing, and its developer wants Claude to comment on them. Since the script has the bytes, it can put the picture directly into the request.

The Messages API's `base64` source type does that. Base64 is a way of writing binary data as text. The image block's `source` needs three fields: `type`, `media_type` for the format, and `data` for the encoded string. This Python code fetches a sample JPEG with `httpx2` and builds the block:

```python
import base64
import httpx2

image_url = "https://platform.claude.com/docs/images/vision-example.jpg"
image_data = base64.standard_b64encode(httpx2.get(image_url).content).decode("utf-8")

image_block = {
    "type": "image",
    "source": {"type": "base64", "media_type": "image/jpeg", "data": image_data},
}
```

The `decode("utf-8")` call turns the encoded bytes into a string. The finished block goes into the `content` array of a `user` message, alongside a text block holding the question.